**`user.id` survives account deletion**

`user.id` is always set on a Compliance API local session (a Claude Enterprise session on a user's machine), including after the account is deleted. Two neighboring fields can be empty. `user.email_address` is `null` when the account has been deleted or the user no longer belongs to an organization that the key can read, and `workspace_id` is `null` when the session had no associated workspace. An excerpt with both empty:

```json
{
  "workspace_id": null,
  "user": {
    "id": "user_01HqRsTuVwXyZaBcDeFgHiJk",
    "email_address": null
  }
}
```